**Q: I finished the setup interview for the ai-governance-legal plugin, and Claude asked if I wanted to see what it could help with. Is that scripted?**

Yes. In the anthropics/claude-for-legal repository, the plugin's cold-start-interview skill instructs Claude to make that offer once it has written your practice profile, the configuration file describing your AI governance positions. The wording is "Want to see what I can help with?", and a yes brings up a specific list of the plugin's capabilities. The skill's stated reason is that a single offer solves two problems: the cold-start problem, where you don't know what to do first, and the value-prop problem, where you don't know what the plugin can do. Claude skips the step if you already named a concrete first task during the interview.